Planners at a wedding venue keep long-running chats with an agent about seating and menus. After the venue's developer rolled the server back to 0.16.x, one of those chats began failing with `unknown_error`, and a planner asked when it would be restored.

It won't be. Self-hosted Claude Managed Agents releases 0.16.x and earlier can't always continue a session that the newer release served. A session that fails with `unknown_error` after such a rollback has ended and can't continue.

The planner needs a new session, which is the fix whenever an existing session fails after a rollback to these releases. The error type determines only whether the earlier session can come back. Unlike `unknown_error`, a session that shows `model_request_failed_error` on every turn can continue after the next upgrade.